**Q: When an MCP server asks the user to fill in a form, can my app tell that the session is waiting on a person? And what happens to that form in a headless run?**

Version 0.3.280 of the Claude Agent SDK for TypeScript addressed both. `session_state_changed` events, which you enable with `CLAUDE_CODE_EMIT_SESSION_STATE_EVENTS=1`, began reporting `requires_action` while an MCP elicitation (a server's request for user input) waits on the user, as they do for permission prompts. The same release changed headless sessions to cancel an MCP server's pending form question when the tool call that drew it ends, so the form doesn't outlive its call.